An analytics manager's team spends its weeks producing reports for other departments. He would like colleagues to ask their own questions of the warehouse, but worries they'll misread tables or use terms differently than the company does.

Cyera addressed both concerns when it opened self-service data analytics to the whole company through Claude, according to Anthropic's case study. Access ran over a governed Snowflake semantic layer, which Cyera's data engineering team built from 40 documented tables organized by department. The team paired the layer with a built-in skill on company-specific definitions and conventions. "Everyone in the company is doing self-service analytics now," said VP of AI Steve Klementowski, and the case study reports that the analytics team spends less time producing reports and more time improving the data and context people query against.